**The Claude Admin API says `tag_value_not_on_list` for a perfectly ordinary string. What does it want from me?**

That HTTP 400 from Update Project Tags (beta, for eligible Claude Enterprise organizations) means the tag key is restricted to a list. Such a key accepts only its active listed values, plus the value the project already has, and what you sent is neither of those.

Add the value to the key's list first, then repeat the request. If the value is on the list but archived, it has to be made active again, which is done in claude.ai's settings. The code appears in `error.details.error_code` of the response body.